# Questions administrators ask about Claude Code 2.1.359

The answers describe Claude Code 2.1.359, released January 5, 2027.

**Our firewall matches JA4 fingerprints of TLS handshakes. Should we replace the old one?**
No. Keep it and add the new one beside it. The release removed ML-DSA-44 from handshakes with most non-Anthropic servers, which changed the fingerprint for those connections.

**Did our managed `false` for `sandbox.enableWeakerNetworkIsolation` stop applying?**
It still worked in that release, as did `true`. The setting was deprecated, however, in favor of listing `com.apple.trustd.agent` in `sandbox.network.allowMachLookup`.

**Where did npm's logs from sandboxed commands go?**
On macOS and Linux they moved to the sandbox's temp folder. By default, sandboxed commands lost write access to `~/.npm/_logs`.

**Which git version do self-hosted runners need?**
Git 2.29 or later became necessary in one case: a session without workspace trust, such as one using `--trust-workspace false`, performing git reads that download objects missing from a partial clone.

**Why does the VS Code panel reject a session from a different account?**
With telemetry or feature flags off, the panel was changed to refuse to continue another account's session. The user can run `/fork` to carry on in a copy of it.

**How do we see which version a machine has?**
Run `claude --version`.